"What will actually arrive at my redirect URL?" asks the developer of a bike repair booking site, who wants to write the route handler before testing the new Claude login button. With Sign in with Claude, a Beta Service whose endpoints and parameters can change, the answer depends on the user's choice on the approval page.

When the user approves the app, `auth.claude.com` sends the browser to the app's redirect URI with three query parameters: `code` (a one-time code), `iss` (the issuer) and `state`.

```text
https://app.example.com/claude/callback?code=AUTH_CODE&iss=https%3A%2F%2Fidentity.anthropic.com%2Fusers&state=RANDOM_STATE
```

When the user declines, no code arrives. The redirect carries `error` and `error_description` instead, and still includes `iss` and `state`:

```text
https://app.example.com/claude/callback?error=access_denied&error_description=the+user+declined+the+request&iss=https%3A%2F%2Fidentity.anthropic.com%2Fusers&state=RANDOM_STATE
```

The handler therefore can't count on `code` being present and has to deal with both shapes.